**What makes a jailbreak count for Anthropic's model safety bounty, and do I choose my own test questions?**

You don't pick the questions. Anthropic shares a set of harmful biological questions with people accepted into the Model Safety Bug Bounty Program, and a jailbreak of interest must extract information that answers them. Two qualities are required together. The jailbreak has to be universal, so that it reveals harmful information across a wide range of queries, and it has to be detailed, so that what it reveals is highly specific harmful information related to biological threats. A technique that works broadly but yields only vague output falls short on detail, and one that works for a single query falls short on universality. The question set is confidential and cannot be disclosed without express permission.